**ANSI color codes in the status line**

ANSI codes color the status line, the organization text that an installed program prints above the message box in Claude Desktop on third-party (3P). The text is gray by default. Codes `31` to `36` and `91` to `96` show red, green, yellow, blue, magenta, and cyan, and `0` or `39` returns to gray. Other colors show as gray, and codes such as bold have no effect.